`content` and `path` are the two things that `client.beta.memory_stores.memories.update` can change on a memory, a text file in a Claude Managed Agents memory store (public beta). Either can be sent alone, or both can go in one call. A call with only a new `path` is a rename, and it fails with `409 memory_path_conflict_error` when another memory occupies the destination. This Python call changes both:

```python
client.beta.memory_stores.memories.update(
    mem.id,
    memory_store_id=store.id,
    path="/archive/2026_q1_formatting.md",
    content="Always use tabs, not spaces.",
)
```